**Q: We run our own data security tools. Is there a way for them to vet a file at the moment someone attaches it in a Claude chat?**

In Claude Enterprise, inference hooks do this. Inference hooks connect Claude to the data security tools an organization already uses. With file checks, in beta as of December 9, 2026, those tools can allow or deny a file when someone attaches it in a chat or project, including chats in the unified Claude experience. The decision can rest on the file's Microsoft Purview sensitivity label or on its content. Anthropic states that file checks don't cover every file or every Claude surface, and its documentation describes what is and isn't checked.